**Could I pass my own per-action options, like a timeout for `navigate`, through the browser toolset's `configs`?**

No. In the browser use tool's `browser_toolset_20260801` entry, a member's value in `configs` may contain only `enabled` and `defer_loading`. Any other field gets the request rejected by the Claude API with `invalid_request_error` before Claude runs. Your application runs the browser, so a timeout belongs in your executor code.

Two more rules cover `configs`. Every key has to be the name of a member tool, so a typo or an invented key fails. At least one member must also stay enabled, so you can't switch them all off. This entry disables one member:

```json
{
  "type": "browser_toolset_20260801",
  "configs": { "zoom": { "enabled": false } }
}
```